A citation can point to a real authority and a real passage and still fail to back the statement it is attached to. The hardest version of this error is partial support, where the passage reaches some elements of the statement and misses others, so the check must compare statement and cited text one element at a time. Anthropic's privilege-log-review skill, in the litigation-legal plugin of the claude-for-legal repository, calls this failure mode a "misgrounded citation".